**What did the claude-quickstarts openshell-policy project want NVIDIA to do about denied connections, and where can an agent find the reason?**

Its ISSUES.md gave OpenShell's maintainers two acceptable outcomes for NVIDIA OpenShell 0.1.2, where a blocked connection under the docker driver was refused without explanation. One was to return the structured answer that the logging docs describe, an HTTP error with a JSON body that states the reason. The other was to change the docs to say that, under the docker driver's transparent mode, a denial is a refused connection and the reason is available only from `policy.local`, at `/v1/denials`. Either would have brought the documentation and the observed behavior into agreement.